A setup assistant for a dental-supply wholesaler's point-of-sale kiosks goes silent whenever an installer script asks for a password. Its developer also hoped it could click through a desktop configuration wizard.

The assistant uses the Claude API's bash tool, where the application runs shell commands that Claude requests, and both problems are limitations of that session. It cannot run interactive commands: `vim`, `less`, password prompts and anything else that waits for input on stdin are out. It is also command-line only, so GUI applications such as the wizard cannot run in it.

A command that waits for input blocks the session forever, so each one needs a deadline. When time runs out, the application kills the shell and everything the command started, restarts the session, and returns a `tool_result` with `is_error` set to `true` and a message such as `Error: command did not finish within 30 seconds`.